Effective treatments for the vast majority of the diseases affecting society today, available by the time a child then in primary school reaches adulthood: this was a prediction from a genomics researcher who measured the timeline by his own son. He grounded his confidence in the acceleration that came from combining genomics with AI. The forecast was made by Professor Joseph Powell of Australia's Garvan Institute of Medical Research in an interview with Anthropic.